# A Pairing Session: Learning the Object Model of the Anthropic Java SDK

Two developers are looking at a first attempt to call the Claude API from Java. The junior one is used to classes with getters and setters.

**Junior:** Autocomplete shows no setter on `MessageCreateParams`. How do I fill it in?

**Senior:** Through its builder. Request and response objects in this SDK have no setters. You build a `Params` instance, hand it to the client method that goes with it, and the SDK deserializes the reply into a Java object. For Messages, `create(...)` accepts `MessageCreateParams` and gives back a `Message`.

```java
AnthropicClient client = AnthropicOkHttpClient.builder().fromEnv().build();

MessageCreateParams params = MessageCreateParams.builder()
    .maxTokens(1024L)
    .addUserMessage("Hello, Claude")
    .model(Model.CLAUDE_OPUS_5_6)
    .build();

Message message = client.messages().create(params);
```

**Junior:** And if my second call needs a higher token limit?

**Senior:** Copy it. `toBuilder()` turns a finished object back into a builder:

```java
MessageCreateParams modified = params.toBuilder().maxTokens(2048L).build();
```

`modified` is a separate object with 2048. `params` still says 1024, because changing a builder never alters something already built.

**Junior:** So every class has `toBuilder()`?

**Senior:** Most do, with two groups of exceptions: unions and enum-like classes have neither a builder nor `toBuilder()`. A union is a type that holds one of several alternatives, and you create one with a static method such as `ContentBlockParam.ofText()`.

**Junior:** `Model` must be the enum-like kind.

**Senior:** Right. Pick a constant like `Model.CLAUDE_OPUS_5_6`, or call `of()` when the value you want has no constant. Don't try passing a `JsonValue`, the SDK's raw JSON wrapper, to `model` instead. On a Messages request that ends in an `AnthropicInvalidDataException`.